**Lab exercise: a smoke test for the Claude API in Python**

Goal: confirm that a machine behind a proxy can send one question to `claude-opus-5-6` with the Anthropic Python SDK and print the answer.

**Step 1. Build the client.** Import `Anthropic` and `DefaultHttpxClient`. The server address goes in `base_url`, and the proxy goes inside `DefaultHttpxClient`, the SDK's own HTTP client class, which retains the default timeouts and connection limits.

**Step 2. Send the request.** Call `client.messages.create` with a model, a `max_tokens` value and a `messages` list holding one user turn.

**Step 3. Print the text.** The reply arrives in `response.content`, which is a list of content block objects and not a string. `TextBlock`, `ThinkingBlock` and `ToolUseBlock` are among the kinds it can hold, so look at each block's `.type` first and read `.text` only from blocks of type `"text"`.

```python
from anthropic import Anthropic, DefaultHttpxClient

client = Anthropic(
    base_url="http://my.test.server.example.com:8083",
    http_client=DefaultHttpxClient(proxy="http://my.test.proxy.example.com"),
)

response = client.messages.create(
    model="claude-opus-5-6",
    max_tokens=16000,
    messages=[
        {"role": "user", "content": "What is the capital of France?"}
    ]
)

for block in response.content:
    if block.type == "text":
        print(block.text)
```

Replace the two example addresses with your own before running the script.

**Step 4. Run it again with SDK logs.** Set the environment variable `ANTHROPIC_LOG` to `debug` and repeat the run; `info` is the other accepted value. The SDK emits its logs through Python's standard `logging` module.

**Check your understanding.** Why does the loop test `block.type`? The list can mix block kinds, so a block must be identified as text before its `.text` is accessed.